Once a user picks a prompt template such as `code_review`, a Model Context Protocol (MCP) client fetches its content by sending the template's `name` together with an `arguments` object holding the values to fill in. MCP's completion API may help by auto-completing those argument values. The method used is `prompts/get`; the required `_meta` fields of specification version 2026-07-28 are omitted below for brevity but are mandatory.

```json
{"jsonrpc": "2.0", "id": 2, "method": "prompts/get", "params": {"name": "code_review", "arguments": {"code": "def hello():\n    print('world')"}}}
```